A market researcher would like her Claude agent on Amazon Bedrock to look things up online, and asks a colleague to switch that on in Terraform. The colleague has to tell her that it is not available there.

In the Anthropic Terraform provider, the `anthropic_beta_bedrock_agent` resource manages a Claude Managed Agents agent, and its optional `tools` argument holds the tool configurations available to the agent, up to 256 of them. One such configuration is written like this:

```terraform
tools = [{ agent_toolset_20260401 = {} }]
```

The `web_fetch` and `web_search` tools are not supported on Amazon Bedrock. A `configs` entry that names either one fails with a 400 error, so the colleague must leave both names out of any `configs` entry.